`customize` is a skill in the Law Student plugin, listed in the Claude marketplace, that offers guided customization of the law-student study profile. It lets a student change one thing without re-running the whole cold-start interview, which is the plugin's about-you interview and materials intake. Items that can be adjusted include current classes, learning style and outline preferences.